**`jsonb` key order in `PostgresSessionStore` (Claude Agent SDK for Python)**

`PostgresSessionStore` is the Postgres reference adapter for the `SessionStore` protocol in the Claude Agent SDK for Python. It lives in `examples/session_stores/postgres_session_store.py` and is neither packaged nor maintained as production code. The adapter writes one row per transcript entry and keeps the entry itself in a `jsonb` column. Postgres `jsonb` does not preserve the original order of object keys. When an entry is read back, shorter keys come first, and byte order decides after that.

```sql
entry       jsonb  NOT NULL,
```